`max_uses`, `max_tokens` and `caching` are fields that the `advisor` setting of Claude Managed Agents (beta) does not have, a difference from the advisor server tool on the Messages API. Delivery differs as well: Managed Agents sends the advisor model's guidance through thread events, not `advisor_tool_result` blocks. Two things are shared between the surfaces, namely the split between plaintext and redacted result variants and the model compatibility table for valid pairings. Advisor models in Managed Agents aren't available on Amazon Bedrock.